**Connecting a new server after the first turn**

A chat that began with a calendar server may later need a Jira server as well. The Messages API's MCP connector (beta) allows a Model Context Protocol (MCP) server to join a conversation that is already under way, provided that two beta headers are sent. One is an MCP header with pinned tool list support, either `mcp-client-2026-09-15` or `mcp-client-2026-11-21`. The other is `inline-tools-2026-09-15`. In the Python SDK's `client.beta.messages.create`, the argument looks like this:

```python
betas=["mcp-client-2026-09-15", "inline-tools-2026-09-15"]
```